**What exactly does Claude do with chargeback requests at N26? Is it only translating the paperwork?**

Translation is one of three steps. Anthropic's customer story says that for chargeback requests at the bank N26, Claude translates the documentation, analyzes the claims and recommends decisions on complex cases that have multiple verification requirements. On the decision itself, the story describes Claude's output as a recommendation. Carolina Tavares, Lead Product Manager at N26, said of this work: "Claude was able to identify some details that the human eye missed."